Clicks that appear to be ignored, or a live SSE event stream that never connects, can mean two servers are sharing port 3000 in the assistant-ui × Claude Managed Agents quickstart. According to its setup guide, an old server does not stop `next dev` from starting, and nothing reports that requests are being divided between them. More than one PID from the first command below confirms the problem, and the second removes the strays. Dropping `-sTCP:LISTEN` would catch unrelated processes too.

```bash
lsof -ti:3000 -sTCP:LISTEN
lsof -ti:3000 -sTCP:LISTEN | xargs kill
```